**Decision guide: finding the BotDelegate callback for passwords, raw audio or transcription**

The Zoom plugin (anthropics/knowledge-work-plugins) shows a Linux bot for the Zoom Video SDK whose `BotDelegate` class overrides the callbacks of `IZoomVideoSDKDelegate`. A developer adapting it can start from the kind of event that the bot has to handle.

**If the concern is a session password,** two callbacks apply. `onSessionNeedPassword` and `onSessionPasswordWrong` are grouped as password events, and each is handed an `IZoomVideoSDKPasswordHandler*`.

**If the bot works with raw audio,** the example offers two callbacks that it labels optional:

```cpp
// Audio raw data (optional)
virtual void onMixedAudioRawDataReceived(AudioRawData* data_) override;
virtual void onOneWayAudioRawDataReceived(AudioRawData* data_, 
                                         IZoomVideoSDKUser* pUser) override;
```

The signatures show the difference. The mixed callback gets only the `AudioRawData*`, whereas the one-way callback is given an `IZoomVideoSDKUser*` as well. The share audio callback, `onShareAudioRawDataReceived(AudioRawData*)`, is present only as a stub, an override with an empty body. The example's `onSessionJoin()` also treats raw audio as optional: after audio starts successfully, it calls `audio->subscribe()` under the comment "Subscribe to raw audio (optional)".

**If the bot needs live transcription,** the example header supplies only empty overrides. There are five, and their parameters differ. `onLiveTranscriptionStatus` takes a `ZoomVideoSDKLiveTranscriptionStatus`. `onLiveTranscriptionMsgReceived` takes a `const zchar_t*`, an `IZoomVideoSDKUser*` and a `ZoomVideoSDKLiveTranscriptionOperationType`. Both `onLiveTranscriptionMsgInfoReceived` and `onOriginalLanguageMsgReceived` take an `ILiveTranscriptionMessageInfo*`, and `onLiveTranscriptionMsgError` takes two `ILiveTranscriptionLanguage*` arguments.